Two developers at a market-research agency disagree about how to capture interviews held on Zoom. Ingrid wants a quiet service that only transcribes, and Tunde wants a bot that attendees can see and that can control the meeting.

The RTMS bot guide in the partner-built Zoom plugin, found in Anthropic's anthropics/knowledge-work-plugins repository, separates the two cases. It recommends RTMS (Real-Time Media Streams), where an invisible read-only service subscribes to meeting streams over WebSockets, in four situations:

- Only observing or transcribing is needed, with no interaction.
- Invisible operation is wanted.
- External meetings are being processed, with permission.
- Minimal resource usage is wanted.

Ingrid's plan matches the first two, and any external meetings she processes need permission. Tunde's plan does not fit, because an RTMS bot is read-only and absent from the participant list. For visible participant bots with full meeting control, the guide's alternative is a Meeting SDK Bot (Linux).